**Q: I like that Claude asks fewer clarifying questions in auto mode, but I still want to approve actions myself. Can I have both?**

Yes, through an output style. Claude Code's auto mode, where a classifier model reviews actions in place of routine permission prompts, also nudges Claude to keep working instead of stopping for clarifying questions. That nudge isn't absolute: Claude still asks when your prompt or a skill explicitly relies on it asking.

If you want stronger autonomous behavior while staying in a permission mode that still prompts you, set the Proactive output style instead of switching to auto mode. You keep the permission prompts of your chosen mode that way.